Looking for savings, a hotel-software vendor considers turning its Claude Sonnet 5.5 agent down a notch on multi-hour feature builds. The repository has a solid test suite.

On long-horizon coding, effort (how much the model thinks, calls tools, and verifies itself) is a real tradeoff. At `medium`, Claude Sonnet 5.5 scored 62.7% on Anthropic's internal agentic-coding benchmark, against 77.8% at its default, `high` (1 attempt per task). On the SWE-bench Pro subset it scored about 7 points lower for about 59% of the cost per task (2 runs each).

Re-running failures turns that tradeoff back into a saving: run every task at the lower level, then retry at higher effort only those that fail. This needs a reliable failure signal, such as the vendor's tests, and each first-pass failure takes two runs' worth of time.